# Code review: a script that blocks a domain for a Claude Tag Bundle

The change under review calls Create Bundle Domain, a beta Claude Tag endpoint of the Claude API. A Bundle Domain is a network rule that allows or blocks requests in the sessions that can use a Bundle.

```bash
curl https://api.anthropic.com/v1/organizations/claude_tag/bundles/$BUNDLE_ID/domains \
    -H 'Content-Type: application/json' \
    -H 'anthropic-version: 2026-10-21' \
    -H 'anthropic-beta: experimental-claude-tag-2026-10-21' \
    -H "Authorization: Bearer $ANTHROPIC_API_KEY" \
    -d '{"action": {"type": "block"}, "match": {"hosts": ["*.example.com"]}}'
```

**Headers.** The four lines match Anthropic's example call for this endpoint: `Content-Type: application/json`, `anthropic-version: 2026-10-21`, `anthropic-beta: experimental-claude-tag-2026-10-21`, and `Authorization`. The beta value and the version end in the same date, `2026-10-21`, and the example sends them together.

**Authentication.** The API key travels as a bearer token. That header sits in double quotes so that the shell expands `$ANTHROPIC_API_KEY`, while the fixed headers use single quotes.

**Body shape.** The minimal body is correct. `action` is an object with a `type`, here `{"type": "block"}`, and `{"type": "allow"}` is the other choice. `match` is an object holding a `hosts` array.

**Requested change.** `*.example.com` does not cover `example.com` itself. If the bare domain should be refused too, add it as a second entry in `hosts`. A lone `*` is not an option, since it cannot be used in a block.

**Notes for the author.** With `methods` and `ports` omitted, a block covers every method and every port. A Bundle attached closer to the channel can override a block, and in an Anthropic-hosted environment the rule does not reach Claude's fetch tool or API requests and Git operations on GitHub.